**Worked Example: One Delivery-Scheduling Conversation in Claude Managed Agents**

A furniture retailer runs a scheduling agent with a custom tool that looks up delivery slots. Everything its application tells the session travels through `POST /v1/sessions/{id}/events`. In the Python SDK that is `client.beta.sessions.events.send(session.id, events=[...])`, and each object in the `events` list carries a `type`.

1. The customer asks for a sofa delivery next week. The application sends the text as a `user.message` event.
2. While the agent is running, the customer presses Stop. The application sends `user.interrupt`, which interrupts the agent, and later sends the corrected request as another `user.message`.
3. The agent calls the slot lookup tool. The session goes idle with `stop_reason: requires_action`, meaning it is blocked until the application sends `user.custom_tool_result`, the event that supplies a custom tool call's result.
4. Meanwhile the application learns the customer's timezone. This is runtime-fetched context that should hold for the current turn and all later ones, which is the job of a `system.message` event. The agent's primary model is Claude Opus 4.8, which supports that event.

Timing matters at step 4, because the session is still blocked:

| Events in one request, in order | Outcome |
| --- | --- |
| `system.message` alone | Rejected until the pending tool events are resolved |
| `user.message`, `system.message` | Rejected until then, unless async tools are in use |
| `user.custom_tool_result`, `system.message` | Accepted |

The application therefore waits for its slot lookup to finish and sends one request with the tool result first and the system context behind it. The same restriction applies when the session is blocked on `user.tool_confirmation`. With async tools, a `system.message` can also follow a `user.message` in the same request.